A change ticket at a furniture retailer has one empty field: "identities to permit." The developer of its shopping assistant must fill it in, because the company's Google Cloud organization grants access only to its own members.

The ticket is for customer-owned storage in Enterprise Frontier Safeguards (EFS, in beta), which keeps Sealed Safety Data in the retailer's bucket. With domain-restricted sharing on, eight accounts must be allowed:

```
anthropic-efs-ingest@anthropic-storage-us.iam.gserviceaccount.com
anthropic-efs-read@anthropic-storage-us.iam.gserviceaccount.com
anthropic-efs-maintenance@anthropic-storage-us.iam.gserviceaccount.com
anthropic-efs-media-erasure@anthropic-storage-us.iam.gserviceaccount.com
anthropic-efs-verify@anthropic-storage-us.iam.gserviceaccount.com
anthropic-efs-transcripts@anthropic-storage-us.iam.gserviceaccount.com
anthropic-efs-review@anthropic-storage-us.iam.gserviceaccount.com
service-123456789012@gs-project-accounts.iam.gserviceaccount.com
```

The first seven belong to Anthropic. The eighth is the project's own Cloud Storage service agent, which uses the bucket's key, and `123456789012` is replaced with the retailer's project number. Leaving accounts unallowed stops the Terraform apply with an error.